Applying your usual bucket baseline to a Google Cloud bucket used for Enterprise Frontier Safeguards (beta) customer-owned storage is risky, since changes to what the Terraform setup file created may lose data or cut off Anthropic's access. Check any such baseline against these limits:

* **Never add:** a lifecycle rule that deletes objects.
* **Never turn off:** versioning.
* **Never turn on:** soft delete, a retention policy, object retention, a default hold, or Requester Pays.